Claude was Bito's pick after the company, which builds AI agents for software developers, evaluated various AI models. Amar Goel, Bito's CEO, explained the decision this way: "We chose Claude for its superior understanding of complex technical queries and safe handling of sensitive data. Its ability to understand and generate executable code set it apart from other LLMs." LLMs here means large language models.